A team on Claude Opus 4.8 that wants a drop-in upgrade at unchanged pricing ($5/$25 per million input/output tokens) can move to Claude Opus 5. Prompts become cacheable from 512 tokens instead of 1024, and traffic leaves the combined Opus 4.x rate-limit pool for a separate bucket. Aimed at enterprise work and complex agentic coding, the model costs half of Claude Fable 5.1, while Fable stays the top capability tier. Limits are 128K output and 1M context, by default and at most. Only the Claude API provides fast mode for Claude Opus 5.